Quality assurance (QA) in Section 10.8 of the clinical-trial-protocol skill, part of Anthropic's anthropics/healthcare repository, includes standard operating procedures (SOPs) and audits. Sponsor SOPs cover all aspects of study conduct, such as monitoring, data management and safety reporting. Site SOPs cover site-specific procedures such as informed consent, adverse event (AE) reporting and lab processing. Training on SOPs is required. The audit provisions are periodic audits of sites by the sponsor's QA department, FDA inspections that may be for cause or routine, and inspection-ready study files maintained at sites.